A marina manager runs berth bookings on a niche system that appears on no list of supported apps. She wants those bookings available to her other automated tasks, but she is nervous about software altering her records.

In Claude for small business, Anthropic's workflow offering for owners, an unsupported system is usually not a dead end. She tells Claude what the system is and what she needs, and Claude builds the connection so that her other workflows can use that data. Anthropic's answer to whether this is possible is "Usually, yes," so it may not work for every system.

Two limits address her worry. The connection is read-only to start, and any changes wait for her approval. Claude asks her to approve what it can read and change. Meanwhile, every workflow also runs from a spreadsheet, a PDF or a forwarded email.